The `list` method under `client.beta.dreams` in the Python SDK returns a workspace's dreams newest first. Dreams are research-preview memory curation jobs in Claude Managed Agents. Archived dreams are omitted unless `include_archived` is `true`. `limit` has a default of 20 and a maximum of 100, and the `page` cursor paginates. C# and Go name these options `IncludeArchived`, `Limit` and `Page`.

```python
for listed_dream in client.beta.dreams.list(limit=20):
    print(listed_dream.id, listed_dream.status)
```